# Questions and answers about Claude export download links

**How long does the link in a Claude data export email last?**
It expires 24 hours after it's created. It may also work only once, so download the file as soon as the email arrives.

**My link expired. Have I lost the export?**
Usually not. Go back to Settings > Privacy on the Claude web app or Claude Desktop, click "Export data" again, and a new link will be emailed to the address associated with your account.

**When does repeating the export not work?**
It doesn't work when Anthropic sent the link because your personal Claude account closed. That export can't be run a second time. If such a link has expired or won't open, contact Support soon, because the export can't be sent again once the account's data has been deleted. In some cases an owner of your organization may need to contact Support on your behalf.

**All I got was a small file named `manifest.json`. Where is my data?**
That file holds the links to your data. Open it, then follow the links one at a time while signed in to the same Claude account. Let each file finish downloading before you open the next link.

**Can I use the link while signed out?**
No. Downloading the data requires being signed in to your Claude account.